After every customer call, the reps on a sales manager's team spend time typing notes into the customer database, and he still lacks a clear picture of the pipeline. The Powered by Claude directory lists three sales and go-to-market (GTM) products for problems like his. Attention is an AI-powered sales agent platform that automates post-call activities and scores conversations and opportunities, and its AI agents handle updates to the CRM (customer relationship management system). Day.ai is an AI-native CRM that combines a meeting assistant, CRM and knowledge base in a single solution. Clay is a GTM development environment offering AI-powered data enrichment and automated workflows. Attention's listing addresses his second complaint too, saying its agents give revenue leaders real-time sales visibility.